**Troubleshooting: a rule in an Agent Skill is skipped**

**Symptom.** Your Agent Skill (instructions in a `SKILL.md` file) states a rule, but the Claude instance using the Skill did not apply it. For example, you requested a regional sales report, and the query came back without filtering out test accounts, although the Skill mentions that filter.

**Possible cause.** The rule may be present but not prominent enough.

**Procedure.** Call the instance running the Skill Claude B, and the instance that helps you author it Claude A. Share the current `SKILL.md` with Claude A and describe what you saw:

> I noticed Claude B forgot to filter test accounts when I asked for a regional report. The Skill mentions filtering, but maybe it's not prominent enough?

**Fixes Claude A might recommend:**

- Reorganize the Skill so the rule stands out.
- Strengthen the wording, for instance "MUST filter" in place of "always filter".
- Restructure the workflow section.

**Verify.** Apply the refinements and test Claude B again on similar requests.

**Finding the next problem.** Keep this observe-refine-test cycle going as new scenarios arise. When improving an existing Skill, give Claude B actual tasks instead of test scenarios, and record where it struggles, where it succeeds and where it makes unexpected choices. Teammates can reveal gaps that your own usage patterns miss. Share the Skill, watch how they use it, and ask whether it activates when expected, whether the instructions are clear and what is missing. Then incorporate their answers.